**Briefing for product designers: what a chat interface on Claude Opus 5.6 can offer for thinking**

Claude can return thinking blocks, which hold its reasoning, alongside the text of its answer. Three properties of Claude Opus 5.6 on the Claude API limit what a settings screen and a progress indicator can promise.

**A toggle labelled "turn thinking off" cannot be built.** The `disabled` setting returns a 400 error on Claude Opus 5.6, as it does on Claude Sonnet 5.6 and Claude Opus 5.5. Removing the `thinking` parameter from the request does not help, because these models then use adaptive thinking anyway.

**A toggle labelled "show reasoning summary" can be built.** On Opus 5+ and Sonnet 5+, a request with no `thinking` parameter gets adaptive thinking with `display` at its default of omitted, and the thinking text is empty. That is the off position. The on position is an explicit opt-in, shown here in the Anthropic Python SDK:

```python
with client.messages.stream(
    model="claude-opus-5-6",
    max_tokens=64000,
    thinking={"type": "adaptive", "display": "summarized"},
    messages=[{"role": "user", "content": "Compare these two itineraries"}]
) as stream:
    for event in stream:
        if event.type == "content_block_delta":
            if event.delta.type == "thinking_delta":
                print(event.delta.thinking, end="", flush=True)
```

**A live ticker of reasoning in progress does not fit this model.** On Claude Opus 5.6 and Claude Sonnet 5.6, the summary is delivered when its thinking block finishes and not before. A mockup in which reasoning scrolls past while the block is still open shows something that the stream will not supply. A placeholder during the block, replaced by the summary once the block ends, matches the actual timing.